The `--google-cloud-*` flags and `ANTHROPIC_GOOGLE_CLOUD_*` variables configure the `ant` CLI for Claude Models on Google Cloud (Anthropic managed). They cover three settings: the project, the workspace ID and the location. Setting any one is enough for the CLI to use them, and it then obtains its credential from Google Application Default Credentials. In the CLI's credential order, these settings rank below the Workload Identity Federation environment variables and above the active profile, the named configuration file resolved from `active_config`.